**A near-zero input count on every request of a cached Claude assistant**

A usage dashboard shows almost no regular input for a research assistant, both on its opening request and on follow-ups, although each prompt holds tools, instructions, documents and chat history. The number is correct. The last prompt caching breakpoint sits on the final user message, and the figure includes only what comes after that breakpoint. The rest of the prompt appears under `cache_creation_input_tokens` or `cache_read_input_tokens`. The near-zero field is `input_tokens` in the Claude Messages API response's `usage`.